**Shorter waits at automatic compaction, paid for in usage**

When a Claude Code conversation grows large enough for automatic compaction, which swaps the conversation for a summary, you would otherwise wait while that summary gets written. On Pro, Max, Ultra, and Team plans, in supported sessions, Claude Code can write it earlier, in the background, while there is still room in the context. Every summary produced this way is counted against your usage. This behavior is named precompute compaction, and its setting is `precomputeCompactionEnabled`.